Numerical errors, missed coverage, unsupported conclusions and retrieval problems are among the failure modes that one investment firm watches for when testing a model. Its tests also ask positive questions about planning, tool selection and use, locating and analyzing evidence, error recovery, checking of intermediate results and delivery of a grounded final product. Each model is examined alone and again in the firm's agentic environment, where it gets the tools, files and requirements of real users. This is the approach of Balyasny Asset Management, as Charlie Flanagan, its Chief AI Officer, explained in September 2026.